**I group models into families by checking whether the ID contains "opus" or "sonnet". Anything wrong with that?**

Yes: you should not infer a model's line from its `id`. The Claude Models API gives you the answer directly in the `line` field, which names the model line a model belongs to. For example, Claude Opus 4.5 and Claude Opus 4.6 both report `opus`. The values are `haiku`, `sonnet`, `opus`, `fable` and `mythos`, and more lines may be added, so your code should tolerate a value it hasn't seen. When a model belongs to no line, `line` is `null`; leave it ungrouped instead of guessing from the identifier.